**Who can use a stored secret, and who can see it**

A colleague holding the developer role, or a higher one, in your API workspace can attach the credential stores kept there and can create new ones. Reading those stores gives that colleague metadata and never the secret values, which are write-only. These are the access rules for vaults in Claude Managed Agents (beta), whose scope is the workspace.